**Q: Could someone show me the JSON my MCP server should return to ask the user to confirm a booking in a form?**

In Model Context Protocol (MCP) version 2026-07-28, the server requests form-mode elicitation by answering the `tools/call` request with a result like this one (`_meta` omitted):

```json
{
  "resultType": "input_required",
  "inputRequests": {
    "bookingConfirmation": {
      "method": "elicitation/create",
      "params": {
        "mode": "form",
        "message": "Please confirm your Barcelona vacation booking: flights June 15-22, beachfront hotel, total $3,000.",
        "requestedSchema": {
          "type": "object",
          "properties": {
            "confirmBooking": { "type": "boolean" }
          },
          "required": ["confirmBooking"]
        }
      }
    }
  },
  "requestState": "opaque-string-from-the-server"
}
```

The `message` explains the purpose, and the client builds and validates the form from `requestedSchema`. On retry, the client returns answers under the same `bookingConfirmation` key and echoes `requestState`. The client must have declared form mode support.